An organization's custom conversation retention period can run out without removing anything that was attested about its security controls in claude.ai. An end date arriving removes nothing either, and neither does an attestation ending automatically. In all three situations Anthropic continues to hold the two stored parts, the structured fields and the written comment, of the Security posture attestation.